**Everything in the Compliance API comes back newest first, correct? I'm merging several listings into one view.**

Only some of it does. Activities are newest first, and so are local and remote sessions. Chats and chat messages run oldest first, and session messages are oldest first by default. The endpoints for organizations, projects, users, roles, and groups each have their own endpoint-specific order.

This matters for paging too. A cursor parameter such as `after_id` only picks the page direction, meaning the next page in result order. The time direction comes from the endpoint's sort order. On activities, `after_id` therefore reaches older entries, while chats advance through an oldest-first list.